The Claude API lists more models for extended thinking than any other platform, five in all. Extended thinking is the legacy Messages API setting that gives Claude a reasoning budget through `budget_tokens`. Four of the five match Claude Platform on AWS exactly: Claude Opus 4.5 and Claude Haiku 4.5 are available, and Claude Opus 4.6 and Claude Sonnet 4.6 are deprecated. The fifth is Claude Mythos Preview, which has available status on the Claude API and is absent from the Claude Platform on AWS list.